# Lesson: stub handlers first, real browser later

A convenient way to build an executor for Claude's browser use tool (`browser_toolset_20260801`) in Python is to begin with stand-ins. The executor is the code that runs Claude's member tool calls and produces their results. These stubs show which inputs to read and what to return:

```python
def handle_browser_action(name, tool_input):
    if name == "navigate":
        return f"navigated to {tool_input['url']}"
    if name == "type":
        return f"typed: {tool_input['text']}"
    if name == "left_click":
        target = tool_input["target"]
        if target["type"] == "ref":
            return f"clicked {target['ref']}"
        return f"clicked at ({target['x']}, {target['y']})"
    if name == "screenshot":
        return [{"type": "image", "source": {
            "type": "base64", "media_type": "image/png", "data": PLACEHOLDER_PNG}}]
    raise ValueError(f"Unknown or unimplemented member: {name}")
```

`PLACEHOLDER_PNG` stands for base64 image data. The click branch splits in two because a target is either an element reference, obtained from `read_page` or `find`, or a point in the viewport.

Return types differ by design. A result's `content` accepts a string or a list of content blocks. `navigate`, `type` and `left_click` answer in text, as a `read_page` branch would, while `screenshot` answers with an image. A real implementation also attaches a `browser_state` block to navigation and tab-management results.

The calling code iterates over `response.content` and passes over anything where `block.type != "tool_use" or block.toolset_name != "browser"`, which is also the place to route other tools if you declare them. For each remaining block it creates `{"type": "tool_result", "tool_use_id": block.id, "toolset_name": "browser"}` and invokes the handler inside `try`.

Should the handler raise, `content` becomes `f"Error: {err}"`, `is_error` becomes `True`, and a `failed` flag is set. From then on, the rest of the turn's blocks aren't run. Each gets `is_error: True` and the text `Not executed: an earlier action in this turn failed.`